A small law firm's associate has a client who wants to name a bakery after the owner's last name and hometown. She suspects the name might fail on its own terms, whether or not anyone else uses it, and wants those problems checked first.

That is the job of the knockout check in the `clearance` skill, part of the `ip-legal` plugin in Anthropic's anthropics/claude-for-legal repository. It runs before any database search and tests the proposed mark for intrinsic bars, meaning problems that kill a mark regardless of prior registrations. The skill lists eight: generic, descriptive, deceptive, geographic, surname, false connection, prohibited matter and functional. For the bakery name, the surname and geographic bars are among those assessed. She starts it with `/ip-legal:clearance` and receives flags to evaluate herself, since the skill does not conclude that a mark is clear.